**I switched credentials to a different Claude workspace, and now `ant apply` won't touch my project. What's it objecting to?**

It's objecting to the mismatch with your lockfile. `claude-lock.json` records the organization and workspace where your Claude API resources live, and the `ant` CLI's `ant apply` refuses to run when your credentials resolve to any other organization or workspace.

If the switch was accidental, go back to credentials that reach the recorded workspace. If you want to manage both, keep one lockfile for each organization or workspace. By default, the command finds its lockfile by searching upward from the current directory. To choose one explicitly, pass `--lock-file <path>`:

```bash
ant apply --lock-file <path> .
```